A school district's device manager has been walking from desk to desk, typing the same proxy address into the desktop Claude app on each staff computer. With several hundred Macs and Windows PCs left, he needs another way.

Claude Desktop on third-party (3P) is set up for an LLM gateway by building and testing the configuration on one device and then exporting it for the fleet. On that one machine he completes the gateway settings under **Developer > Configure Third-Party Inference…** and tests them. He then opens the configuration window again and clicks **Export**. The result is a `.mobileconfig` file for macOS or a `.reg` file for Windows. He deploys that file through the district's MDM, its mobile device management system, and no longer enters the settings by hand on each computer.